A security lead evaluating vendors has a habit of asking whether a company trusts its own tooling on its own products. She puts that question to Claude Code's automated security reviews. Anthropic answered it in its August 6, 2025 announcement: it said it was using these features, the `/security-review` command and the GitHub action, to help secure the code its team ships to production, including Claude Code itself. Anthropic also said that since it set up the GitHub action, the action had already caught security vulnerabilities in Anthropic's own code and prevented them from being shipped. These are Anthropic's own reports about its internal use, and the security lead can record them in her evaluation as the vendor's claims as of that date.